**Q: I remember the pricing multiplier in Claude Desktop topping out at 1. Still true? And can I price long prompts separately?**

The cap is out of date. Claude Desktop v20.24353.0 (2027-01-05) raised the highest value of `inferenceModelPricingMultiplier` from 1 to 10. Check your fleet before you use the new range, because older versions ignore a value above 1 and can block WSL (Windows Subsystem for Linux) sessions.

Long prompts got their own field in that release too. Entries in the managed setting `inferenceModelPricing` gained `longPrompt`, the rates for long prompts, and `cacheWrite1hPerMtok`, the rate for 1-hour cache writes.